**The prompts annoy me. Can I just run Claude Code in `bypassPermissions` on my laptop? It only hides the pop-ups, doesn't it?**

It removes more than pop-ups. The `bypassPermissions` permission mode skips most permission prompts and also most safety checks, which is why it makes sense only inside an isolated container or virtual machine, and not directly on your everyday machine. Your `deny` rules do still hold in this mode, as they do in every permission mode.

For fewer interruptions on a normal laptop, use auto mode instead. Interactive terminal and VS Code sessions already start there: Claude carries on without stopping for routine approvals, and a classifier model checks actions before they run.